# Code review: chart values for a new route on a Claude Enterprise MCP tunnel

A pull request proposes this change to the Helm chart values of a tunnel stack. The `docs` server has an address in a private range, and the new server's address lies outside the RFC 1918 ranges.

```yaml
gateway:
  config:
    routes:
      docs: http://docs-mcp.example.corp:8080
      Search_API: https://search.example.com:443/mcp
```

**Route name.** `Search_API` is invalid. Names are limited to lowercase letters, digits, and hyphens, so `search-api` works.

**Internal URL.** Drop `/mcp`, because the form is `scheme://host:port` with no path. A route can't be narrowed to one path: it exposes every path on that host and port, both to Claude and to any process able to reach the proxy. Check what else is served on port 443 of this host, and confirm that the MCP server requires OAuth, since routes should go only to such servers and, where sign-in needs it, to their authorization server.

**TLS trust.** The route is `https://` and the certificate comes from a public CA, so `upstream.tls.include_system_cas` must be `true`. The same setting serves a CA added to the proxy's image. Any other private CA would call for `upstream.tls.ca_file` and a bundle mounted in the proxy's container.

```yaml
gateway:
  config:
    routes:
      docs: http://docs-mcp.example.corp:8080
      search-api: https://search.example.com:443
    upstream:
      tls:
        include_system_cas: true
```

**Still missing: allowed ranges.** The proxy allows the RFC 1918 private ranges by default, which leaves out the search server. Add the narrowest range covering it to `upstream.allowed_ips`. Include the range that `docs` uses too, because the list takes the place of the default.